**How to build the stub harness for `download_cli.py` in claude-agent-sdk-python**

The verify skill in the anthropics/claude-agent-sdk-python repository gives a recipe for running `scripts/download_cli.py` against fake tools in place of the real network.

1. Create a sandbox with `mktemp -d`, copy the four build scripts into it, and write a sample pinned version.

```bash
SB=$(mktemp -d); mkdir -p $SB/stub $SB/home $SB/repo/src/claude_agent_sdk
cp scripts/{download_cli.py,build_wheel.py,update_cli_version.py,_cli_version_validation.py} $SB/repo/scripts/
printf '__cli_version__ = "2.1.208"\n' > $SB/repo/src/claude_agent_sdk/_cli_version.py
```

2. Write the stubs. The fake `curl` records its arguments, writes `CURL_BODY` or a default script to the file named after `-o`, and exits with `CURL_EXIT`, which defaults to 0. The fake `bash` only records its arguments.

```bash
cat > $SB/stub/curl <<'EOF'
#!/bin/bash
out=""; prev=""; for a in "$@"; do [ "$prev" = "-o" ] && out="$a"; prev="$a"; done
echo "[stub curl] argv: $*" >> "$MARKER"
[ -n "$out" ] && printf '%b' "${CURL_BODY:-#!/bin/bash\necho hi\n}" > "$out"
exit ${CURL_EXIT:-0}
EOF
cat > $SB/stub/bash <<'EOF'
#!/bin/bash
{ echo "[stub bash] argc=$#"; for a in "$@"; do echo "    <$a>"; done; } >> "$MARKER"
EOF
chmod +x $SB/stub/*
```

Both stubs append to the `$MARKER` file because `run_command()` captures the child's output, so stderr messages are swallowed.

3. Run the script under `env -i`, with the stub directory first on `PATH`.

```bash
cd $SB/repo
env -i HOME=$SB/home PATH=$SB/stub:/usr/bin:/bin MARKER=$SB/m \
    CLAUDE_CLI_VERSION=2.1.208 .venv/bin/python scripts/download_cli.py
```

The separate `HOME` stops `find_installed_cli()` from locating the real `claude` binary and copying it into `src/claude_agent_sdk/_bundled/`.

This `curl` stub has one limit. The `${CURL_BODY:-default}` form of expansion treats an empty value as unset, so the stub cannot produce an empty download. Testing the empty-body branch takes a second stub that does `: > "$out"`.